**Experienced with GCP, new to Anthropic's federation. How much Google-side work should I budget for a Cloud Run deployment?**

Very little. Google issues identity tokens automatically to any workload that has a service account attached, so Claude API Workload Identity Federation needs nothing enabled in Google Cloud beyond attaching the right account. On Cloud Run, name a dedicated, user-managed service account when you deploy:

```bash
gcloud run deploy my-service \
  --service-account inference-worker@my-project.iam.gserviceaccount.com
```

Cloud Functions, App Engine, and Compute Engine follow the same principle: attach a dedicated service account to the service or instance, not the Compute Engine default one. GKE is slightly different: for Google-signed tokens there, you enable GKE Workload Identity and bind a Kubernetes service account to a Google service account.